A travel startup prototyped its itinerary planner with Claude Opus 4.5 on Microsoft Foundry (hosted on Anthropic). There the planner paused to reason after each flight search, using the deprecated extended thinking and the `interleaved-thinking-2025-05-14` beta header. Now the startup intends to move to Microsoft Foundry (hosted on Azure) and assumes the setup carries over.

The reasoning between tool calls is interleaved thinking, and its beta coverage differs between the two hostings. Azure-hosted Foundry lists a single beta model for the Messages API: Claude Haiku 4.5. Claude Opus 4.5 has the beta on Anthropic-hosted Foundry but has no interleaved thinking entry on the Azure-hosted side.

The startup can stay on Anthropic hosting, use Claude Haiku 4.5 with extended thinking and the beta on Azure hosting, or pick an Azure-listed model such as Claude Opus 5.5, where the feature is available without a beta.